GC AI built a proprietary knowledge management system that makes relevant documents, sections, and metadata available at the right time for each attorney's workflow. The reason, as Co-founder and CEO Cecilia Ziniti put it: "Many of our users are working with dozens of documents exceeding 100,000 tokens each, quickly filling available context windows." The system manages the complexity of large document sets across legal matters on the Claude-powered platform.